**Building alerts for our code execution integration. Which error codes point to time, load or outages, as opposed to a bad input?**

Three codes fit, and each can come from either sub-tool of the Claude API's code execution tool: `bash_code_execution` (shell commands) or `text_editor_code_execution` (viewing, creating and editing files).

- `execution_time_exceeded`: the tool call ran beyond the maximum execution time.
- `too_many_requests`: the rate limit for tool usage was exceeded.
- `unavailable`: the tool is temporarily unavailable.

If you use programmatic tool calling, which needs `code_execution_20260120` or later and isn't available on Claude Haiku 4.5, an additional time cap applies: each REPL cell has a 90-second wall-clock limit. You'll find the code in the `error_code` field inside the tool result's `content`.